Suppose an admin wants Claude to query Datadog from only some Claude Tag channels. The time to arrange that narrower reach is before saving the connector, because saving takes effect at once across all workspaces and channels. This behavior applies to the first credential added for a service, Datadog included, from Organization settings > Claude Tag > Claude's connectors.